**Why line breaks get folded to spaces**

A patch file's `#` comment header and a note's bullets each need values that fit on a single line. For that reason the Claude Security plugin for Claude Code turns an embedded line break into a space in five places of its `patches.json` record: `title`, `summary`, `tests_run`, the `evidence` of every claim (all bound for the header), and the `text` of every attack path (one note bullet each). Anything needing more room should go in the markdown note fields.